The developer of a museum audio guide is still testing locally with `claude-opus-5-6` on the Claude API. Claude's calls to the exhibit lookup often omit the required gallery number. The tool's definition describes it in three words: "Finds an exhibit."

An invalid tool call, such as one missing required parameters, usually means that Claude had too little information to use the tool correctly. During development, the best remedy is to expand the `description` values in the tool definitions and then try the request again. For the audio guide, the developer might spell out what the lookup returns, what a gallery number looks like, and that every call needs one.

A second route exists for a conversation already under way. The app can answer the bad call with a `tool_result` block that states the problem and sets `is_error` to `true`, after which Claude can call again with the missing value.